**A generic network error for artifacts on older Claude Code versions**

A generic network error while Claude reads an artifact through a proxy could, on older Claude Code builds, be a refused tunnel. Those builds didn't use the "proxy refused the connection" wording when the proxy turned down the tunnel to the host serving artifact content. The older behavior applied to every version before v2.1.238, so the installed version determines which of the two reports a refusal produces.